**Q: We trace Claude Code with OpenTelemetry. Where do tool calls show up when Code Mode's JavaScript makes them?**

On Claude Code v2.1.333 or later, look under the `REPL` call. Code Mode is the experimental, off-by-default feature in which Claude writes JavaScript that makes several tool calls in one step, and `REPL` is the tool that runs that JavaScript. In your traces, find the `REPL` call that ran the code and open its `claude_code.tool.execution` span. The calls that the code made sit beneath that span.

You don't need to learn new span types for them. A call made from code has the same span types as a call that Claude makes directly. Run `claude --version` to confirm that you are on v2.1.333 or later.